**Can I close the stream as soon as the run's end event shows up?**

*To save connections I disconnect on `workflow_run.status_ended`. This is a Claude Managed Agents (beta) session using dynamic workflows. Am I dropping anything?*

Usually you are. After that event the agent receives the run's ending notice and takes a turn on it, and that turn's events arrive later on the stream. The agent can also start another run during the turn, so check for open runs again afterwards. Stay connected until a `session.status_idle` with `stop_reason` `end_turn` arrives while no run is open.

One case differs. When a run ends because the session was archived or terminated, there is no notice and no agent turn, and `session.status_terminated` follows instead. Have your loop exit on that event as well.